Playground, a Claude marketplace plugin that generates interactive single-file HTML explorers, includes six built-in templates to choose from. They are Design Playground, Data Explorer, Concept Map, Document Critique, Diff Review and Code Map. Between them the templates cover visual components, queries and patterns, knowledge mapping, review workflows, line-by-line code review, and the relationships within a codebase.